`CMA_MAIL__PASSWORD='your-password'` is the line that goes in `.env` to give self-hosted Claude Managed Agents on Docker Compose its SMTP password. Single quotes wrap the value, and a single quote within the password is written as `\'`. The password `o'neil42` becomes:

```text
CMA_MAIL__PASSWORD='o\'neil42'
```

Two kinds of password can't be used: one that has a backslash as its last character, and one with a backslash right before a single quote.